The code-modernization plugin's live progress pane handles three ways of working, and each has its own steps, next command and words:

- **rewrite**: map, rules, brief, transform
- same-stack **uplift**: delta catalog, baseline, playbook, working copy
- **reimagine**: spec, architecture, services

By default the pane follows whichever way has the newest files. Setting `track` pins it to one of the three.